**Ingress rule for Claude's token exchange**

*Q: The project holding our workload identity pool is inside a VPC Service Controls perimeter. For Claude Tag's token exchange, I restrict the ingress rule to Claude's federated identity, correct?*

No, this rule allows any identity. If the perimeter restricts `sts.googleapis.com`, the ingress rule for exchanging Claude's token covers that API in the workload identity pool's project and sets the identity to `ANY_IDENTITY`, which Google requires. Allow any source, an access level of `*`.

With the rule in place, anyone can send a token to any pool in that project, though each pool's provider still decides which tokens to accept. Before adding it, confirm that Claude's provider has its attribute condition and that every other provider in the project accepts only tokens you trust. Putting Claude's pool in a project of its own keeps other pools out of the rule.